**Q: I'm writing a parser for the `settings` array that the Claude Compliance API returns. Is every value just true or false?**

No. The response of `GET /v1/compliance/organizations/{organization_id}/settings` lists typed objects, and your parser has to branch on the kind. Boolean settings have a `name` and a boolean `value`. Integer settings have `type: "integer"` and a `value` that is a number or null, where null says that no limit or value is in force. String settings have `type: "string"`, and a null there says that nothing is configured.

```json
{"type": "integer", "name": "account_session_duration_seconds", "value": null}
```

Other kinds exist too, such as string lists, so handle types beyond these three. Settings that the organization's administrators cannot change are generally left out of the array.